Midway through reading her briefing, an advisor spots a citation and types, "Show me the document this came from."

The `/pre-meeting` skill of the Claude for Financial Advisors plugin tells Claude how to respond. Claude lists this directory:

```
${CLAUDE_PLUGIN_ROOT}/providers/
```

If it holds a folder named for the system that returned the citation, Claude reads every file in that folder and follows what it says about showing a cited source. The skill counts this as the advisor's request and not as a read, so it adds nothing to the prep doc.

When no such folder exists, or nothing in it covers showing a source, Claude says it can't open it from there. It then gives her the citation and the link as the doc carries them.